**The skeleton of a Python MCP server file**

To give Claude tools from Python, a `server.py` file has to create a server object, define tools on it, and start the server when the file runs. With version 2 of the MCP Python SDK, the start step sits at the bottom of the file:

```python
if __name__ == "__main__":
    mcp.run()
```

Tool definitions go above that block and refer to the `mcp` variable. That variable is set near the top, here for a room booking server, with the `MCPServer` class:

```python
from mcp.server import MCPServer

mcp = MCPServer("rooms")
```